`CLAUDE_CODE_DISABLE_BG_SHELL_PRESSURE_REAP` set to `1` prevents Claude Code from terminating background shell commands under memory pressure. The default on macOS and Linux is to terminate background shells when two conditions both hold: the operating system reports critical memory pressure, and the session has sat idle for 30 minutes with no turn or subagent running. On Windows the environment variable does nothing, because Windows has no memory-pressure signal. Claude Code v2.1.193 or later is required.